A wedding-venue booking company gives its Claude agent packaged instructions for drafting quotes, and the developer has been asked to wrap "everything we can do with those packages" in a small internal command-line tool. Before writing code, she wants the complete list of commands.

The packages are skills, and the Claude Skills API covers them with eight endpoints under `/v1/skills`. Four act on a skill itself and four act on its versions, so the tool needs eight commands:

```
CreateSkill    POST   /v1/skills
ListSkills     GET    /v1/skills
GetSkill       GET    /v1/skills/{skill_id}
DeleteSkill    DELETE /v1/skills/{skill_id}
CreateVersion  POST   /v1/skills/{skill_id}/versions
ListVersions   GET    /v1/skills/{skill_id}/versions
GetVersion     GET    /v1/skills/{skill_id}/versions/{version}
DeleteVersion  DELETE /v1/skills/{skill_id}/versions/{version}
```

Each request carries an `anthropic-version` header and an API key. The Skills API is out of beta, so the tool sends no `anthropic-beta` header for these calls.